An `auto` denial ends one tool call, not the subagent that made it. In a Claude Managed Agents (beta) multiagent session, when the server denies a subagent's call under the `auto` tool permission, an error tool result is recorded on that subagent's own thread stream and the subagent keeps running. The denial is not cross-posted, so the primary thread carries no event for it.